# Code review: handling `inputResponses` in an ephemeral MCP tool

This review checks a server against MCP SEP-2322 (Multi Round-Trip Requests, Final, created 2026-02-03; the current specification governs later changes). In the ephemeral workflow, the server asks for input through `inputRequests`, and the client retries the call with its answers in `inputResponses`. The server had asked for a GitHub username, and the test client retried with this:

```json
{
  "jsonrpc": "2.0",
  "id": 3,
  "method": "tools/call",
  "params": {
    "name": "get_weather",
    "arguments": { "location": "New York" },
    "inputResponses": {
      "not_requested_info": {
        "action": "accept",
        "content": { "not_requested_param_name": "Information the server did not request" }
      }
    }
  }
}
```

The server under review answered with a `JSONRPCErrorResponse`.

**Comment 1.** Validating is right: a server SHOULD confirm that `inputResponses` is valid and parseable. Error responses, with an appropriate code and message, are for protocol errors such as malformed JSON, an invalid schema or an internal server error that blocks processing. This payload is well-formed.

**Comment 2.** The key `not_requested_info` is no reason to fail. Extra parameters SHOULD be treated as optional, and anything unrecognized or unneeded SHOULD be ignored.

**Comment 3.** The username is still missing and still necessary, so the server SHOULD return a new `InputRequiredResult`:

```json
{
  "jsonrpc": "2.0",
  "id": 3,
  "result": {
    "resultType": "input_required",
    "inputRequests": {
      "github_login": {
        "method": "elicitation/create",
        "params": {
          "mode": "form",
          "message": "Please provide your GitHub username",
          "requestedSchema": {
            "type": "object",
            "properties": { "name": { "type": "string" } },
            "required": ["name"]
          }
        }
      }
    }
  }
}
```